A librarian working with a volunteer programmer wants book suggestions shown as cards in the chat. Testers like the cards but keep asking why each title was chosen.

Anthropic's build-mcp-app skill, in the mcp-server-dev plugin, suggests putting Claude's reasoning in the payload, meaning the data behind the widget (the interactive component an MCP app shows inline). Each item gets a short `note` field explaining why Claude picked it, and the widget renders that note as a callout on the card. Users then see the reasoning inline with the choice.

One step is easy to forget. The skill says to mention the `note` field in the tool description so that Claude populates it. The programmer adds the field to each item, adds the callout to the card, and writes a line about `note` into the description.